**We have three sandbox environments. Does one `helm upgrade` cover them all?**

*Self-hosted Claude Managed Agents on Kubernetes. The server chart upgrade already succeeded.*

No. Upgrade the sandbox chart once per environment, each time with that environment's Helm release name, namespace and sandbox values file. For an environment whose release and namespace are both `cma` and whose values file is `cma-values.yaml`, the command is:

```bash
helm upgrade cma kubernetes/chart --namespace cma -f cma-values.yaml --wait
```

With three environments, you run three such commands. One kind of cluster is an exception: on GKE 1.36.3-gke.1767000 or later, when sandboxes use the `v1alpha1` API, follow the steps specific to your GKE version instead of this command.